**The `list` block versus typed bullets**

A `list` block is how bulleted items are written in `differentiation.json` on the Word path of the `k12-lesson-differentiation` skill (anthropics/k12-teacher-skills), the path on which a renderer produces Word documents. Its schema is:

```
{type: list, label?, ordered?, items[]}
```

Bullet characters (•, -) are never written inside a `text` string. A paragraph collapses line breaks, so typed bullets would run together into one line.